In-app surveys are a Claude Enterprise feature, now generally available, that asks the members of an organization how Claude is helping them. Each survey reaches members as a short card inside the product. The organization's admins are in charge of the setup: they choose which questions are asked and which members get them. Anthropic's Claude changelog lists the feature for the Enterprise account type and under the department "IT and admins."